**Q: No idea where my Claude tokens are even going. Can Claude Code tell me before I start tweaking things?**

Yes. The Claude API skill includes a `cost-optimize` command, which you run inside Claude Code:

```text
/claude-api cost-optimize
```

It does two jobs. It builds a profile of where your workload's tokens go, and it applies the cost levers in order, with prompt caching as the first one. Run it before you go looking for further savings. The search for a cheaper configuration is handled by a separate command, `/claude-api hillclimb`, which comes afterward. Anthropic measured the caching step of `cost-optimize` on tau2-bench retail using earlier models, and the cache breakpoints it produced lowered cost per task.